**How a credential gets onto a Claude Tag request**

An outbound request from Claude Tag receives its credential outside the sandbox, at the point where it crosses the network boundary. The request is checked against match conditions, called rules, that an admin defined, and a request that matches has the credential added to it. The network layer that performs this step in Claude Tag is named Agent Proxy.